Where does an agent's code actually run? In Claude Managed Agents (beta) it runs in a sandbox, either an Anthropic-managed cloud sandbox or a self-hosted one that keeps tool execution on your own infrastructure. The object that defines the sandbox is called an environment. A cloud one is made in Python like this, with `client` as an `Anthropic()` instance:

```python
environment = client.beta.environments.create(
    name="quickstart-env",
    config={"type": "cloud", "networking": {"type": "limited", "allow_package_managers": True}},
)
```

Its identifier is read from `environment.id`.